A tunneling tool is what the partner-built Zoom plugin's Team Chat / Chatbot deployment guide, in Anthropic's knowledge-work-plugins repository, says to use for local testing. The tool exposes the local development host over HTTPS so that webhooks can be tested. The same guide requires a webhook endpoint to be reachable by Zoom over public HTTPS. It names no particular tunneling product.